**Qodo Standards in the Claude Marketplace**

Qodo Standards is a plugin listed in the Claude marketplace at claude.com/marketplace/plugins/qodo-standards. Its one-line summary reads "Optional Qodo rules discovery and standards administration workflows." The summary names two kinds of work, finding Qodo rules and administering standards, and it describes these workflows as optional. The marketplace files the plugin under two categories, Engineering and Code, and the listing carries an "Add to Claude" button.

One field of the listing is the developer tier, which for Qodo Standards is Verified. The marketplace defines the label this way: "Verified plugins come from developers whose identity Anthropic has verified." The thing that Anthropic has verified, in this definition, is the identity of the developer.

Two skills are included in the plugin, `qodo-get-rules` and `qodo-manage-standards`. The first corresponds to the rules discovery half of the summary. According to its description, `qodo-get-rules` retrieves Qodo coding rules and applies them, selecting those relevant to one of four activities: implementation, planning, refactoring or code review. The skill therefore covers two steps, fetching the rules and putting them to use in the work at hand.

The description of `qodo-get-rules` also gives wording on which the skill is meant to be used. The three quoted phrases are "get rules", "load qodo rules" and "relevant standards". A developer who is about to refactor a piece of code and types "load qodo rules" is using one of those listed phrases in one of the four listed activities.